People who want Claude's help growing an email list can install a package of 16 skills built for that goal. The package appears among the plugins in the Claude marketplace on claude.com under the name Email List Growth - Automations.app. Installation goes through the button labeled "Add to Claude" on its listing page.